Append-only history means that each new request adds turns at the end of the conversation and leaves everything earlier untouched. It is the recommended pattern for Claude Fable 5.2, with two exceptions: compaction and context editing may still shorten the history. Following the pattern brings two benefits. The cache hit rate stays high, and none of the model's earlier thinking gets dropped, since preserved thinking invalidates thinking blocks only after a changed point.